A support team lead at an online furniture shop spends her mornings clicking through screens to see what customers have written in about. She would rather ask an AI assistant in ordinary sentences and have it work with the same support data.

Zoho Desk has a listing on the Claude marketplace for this purpose, at claude.com/marketplace/plugins/zohodesk. According to that listing, the Zoho Desk MCP Server lets AI assistants access and manage customer support data using natural language. The page carries an "Add to Claude" option, which opens in a new tab. She would go to the Zoho Desk page on the marketplace and choose "Add to Claude" to bring the connector into Claude.